**Q: How is thinking configured in the Claude Commerce Agents repo, and which calls does it affect?**

Two settings control it: `thinking_mode`, which picks the mode, and the role config's `thinking_effort`, which sets the effort. In anthropics/commerce-agents, every call on `model` sends thinking in `thinking_mode` at that effort. The merchant agent's analysis delegate, which runs on `analysis_model`, does the same.

The default mode is `adaptive`, and every model from 4.6 on accepts it. The other mode, `between_tools`, is narrower: only the models that document it accept it. Check a model's documentation before setting `thinking_mode` to `between_tools`, and on the merchant agent check both `model` and `analysis_model`.